**Skill or Command? Choosing a Tool in the CLAUDE.md Management Plugin**

CLAUDE.md files hold project memory, and Anthropic's CLAUDE.md Management Plugin offers two complementary tools for looking after them: the claude-md-improver skill and the `/revise-claude-md` command. They serve different purposes, so the choice depends on why the file needs attention.

| | claude-md-improver | `/revise-claude-md` |
|---|---|---|
| Kind of tool | Skill | Command |
| Purpose | Keep CLAUDE.md aligned with the codebase | Capture session learnings |
| Trigger | Codebase changes | End of session |
| When to use | Periodic maintenance | The session revealed missing context |

**Has the code changed?** Choose claude-md-improver. It audits CLAUDE.md files against the codebase as it currently stands, and its job is keeping the two aligned.

**Is it time for routine upkeep?** The skill is again the right tool, since periodic maintenance is its intended use.

**Did the session you are finishing expose context that was missing?** Choose `/revise-claude-md`. Run at the end of the session, it writes that session's learnings into CLAUDE.md.

A short way to tell the tools apart is to ask where each gets its material. The skill works from the present state of the codebase, while the command works from the current session.